`/v1/vaults/{vault_id}/credentials` on api.anthropic.com takes a POST that adds a `wag` credential to a vault. The credential enables workload authorization grants, a request-only Claude Managed Agents beta on the Claude API. The body has `display_name` and an `auth` object. This cURL example authenticates with a CLI sign-in token, though any supported credential works in the `Authorization` header (Admin API keys aren't supported).

```bash
curl --fail-with-body -sS \
  https://api.anthropic.com/v1/vaults/vlt_011CZkZDLs7fYzm1hXNPeRjv/credentials \
  -H "Authorization: Bearer $(ant auth print-credentials --access-token)" \
  -H "anthropic-version: 2026-10-21" \
  -H "anthropic-beta: managed-agents-2026-04-01" \
  -H "content-type: application/json" \
  -d '{
    "display_name": "Tickets",
    "auth": {
      "type": "wag",
      "mcp_server_url": "https://mcp.example.com/mcp",
      "scope": "tickets:read"
    }
  }'
```